Anthropic's Hume AI case study credits four Claude qualities for the model's fit with Hume's voice platform. Reliability in following complex prompts was crucial for Hume's diverse use cases, and emotional intelligence excelled at interpreting user expressions. Extensive context handling for long conversations and built-in safety features reduced Hume's development overhead. These claims are made about Claude generally; Claude 3.5 Sonnet is the only version the case study names.